# Troubleshooting: a plugin's served-version change fails

**Applies to:** `POST /v1/organizations/plugins/{plugin_id}` in the Plugins API (Claude Enterprise organizations only, excluding those with HIPAA readiness enabled). This request selects which stored version members receive. In the Python SDK a valid call is:

```python
client.organization.plugins.update(
    "plugin_01Hq3vX8kZcN2mB7pR4tY9wL",
    served_version_id="pluginver_01Jd5sK2nQ8wE4rT6yU1iO3p",
)
```

**`400` about the body.** The endpoint accepts exactly `{"served_version_id": "pluginver_..."}`. Check for a missing or `null` value, an additional field, the word `latest`, or an ID without the `pluginver_` prefix.

**`403`.** A member-owned plugin produces this status. The endpoint changes organization-owned plugins.

**`404`.** The ID does not identify a version of this plugin. Take one from `GET /v1/organizations/plugins/{plugin_id}/versions`.

**`409 scan_pending` or `400 scan_failed`.** Content scanning is on, and the requested version is not one that members can be served.

**`409` without an `error_code`.** Another operation on the plugin is still running, either an upload or a different served-version change. Try again shortly.

**`409 skill_name_taken`.** The plugin lives in the library marketplace, and a skill in the requested version has a name that an organization skill now uses. There are three fixes: pick a different version, upload a version with the skill renamed, or remove the organization skill in claude.ai.

**Any `5xx`.** Do not assume the change was rejected, since it may have been applied. Repeating the request is safe, so retry with backoff and set your own cap on attempts. Before giving up, fetch the plugin and read `served_version_id` to learn the actual state. A `503` normally reflects something temporary, such as a scan result that is unavailable. When it keeps returning, select another version or contact support.